Anthropic's system card for Claude Opus 5 is where the safety evaluations of that model are reported. It can be read at https://www.anthropic.com/claude-opus-5-system-card. The card is about Claude Opus 5, the model released on July 24, 2026 and called `claude-opus-5` on the Claude API. That model now has legacy status, and Claude Opus 5.6 is the current Opus model. Alongside the safety evaluations, the card also covers deployment decisions for Claude Opus 5.